**Cutting a session short while keeping code, with Claude Code in VS Code**

On Claude Code v2.1.339 or later with the **New Look** setting turned on, the VS Code extension can trim a conversation back without touching your code changes. Your session is swapped for a copy that stops just before the message you choose, and the original, including everything that followed, is readable under **Archived sessions**. In the chat panel, hover over the message, click its rewind button, and select **Rewind session to here**.